The treasurer of a community theater asks why the volunteer-scheduling assistant cost $72.50 last month. The developer rebuilds the bill from Claude Opus 4.7's prices per million tokens (MTok). The assistant uses prompt caching, where writing prompt content to the cache and reading it back have their own rates.

| Item | Price / MTok | Used | Cost |
| :-- | :-- | :-- | :-- |
| Input | $5 | 4M | $20 |
| Output | $25 | 1M | $25 |
| 5-minute cache write | $6.25 | 2M | $12.50 |
| 1-hour cache write | $10 | 0 | $0 |
| Cache read | $0.50 | 30M | $15 |

The $0.50 read price is specific to Claude Opus 4.7, as cache read prices differ by model. One saving is available: the Batch API takes 50% off input and output, so 4M input and 1M output tokens sent as batches would cost $22.50 instead of $45.